**Q: Am I right that in the Zoom Apps SDK, `postMessage()` only reaches app instances that are connected, and `connect()` is what makes that connection?**

Yes, that matches how the zoom-apps-sdk skill in the partner-built Zoom plugin for Claude describes them. In the Zoom Apps SDK (`@zoom/appssdk`), which serves web apps running inside the Zoom client, `connect()` connects to other app instances and `postMessage()` sends a message to the connected instances. The pair is how instances of an app communicate. The skill includes an App Communication example, `examples/app-communication.md`, that covers `connect` plus `postMessage` between instances. As with any SDK method, both must be listed in the capabilities passed to `config()` before you can use them.